A tester receives a Linux video program that built without complaint, but it exits at launch because a library it depends on can't be opened.

For the Zoom Video SDK for Linux, this runtime error is "libvideosdk.so: cannot open shared object file". The Zoom plugin, a partner-built Claude plugin in Anthropic's knowledge-work-plugins repository, offers two fixes in its "Common Build Errors" guide. One adds the SDK library folder to the loader path in the shell, with the placeholder path replaced by the real one:

```bash
export LD_LIBRARY_PATH=$LD_LIBRARY_PATH:/path/to/lib/zoom_video_sdk
```

The other sets RPATH, the library search path stored in the program, from CMake:

```cmake
set_target_properties(${PROJECT_NAME} PROPERTIES
    BUILD_RPATH "${CMAKE_SOURCE_DIR}/lib/zoom_video_sdk"
    INSTALL_RPATH "${CMAKE_SOURCE_DIR}/lib/zoom_video_sdk"
)
```

The guide presents these as alternatives. The CMake version sets both `BUILD_RPATH` and `INSTALL_RPATH` to the same folder.